Killing only the shell is not enough when a command requested through the Claude API bash tool hangs: the processes it started must be killed as well, and the session restarted afterward. You add that timeout logic yourself, because Anthropic's minimal Python `BashSession` example omits it. What makes every child killable is a separate process group for the shell, arranged at launch:

```python
self.process = subprocess.Popen(
    ["/usr/bin/env", *unset, "/bin/bash"],
    stdin=subprocess.PIPE,
    stdout=subprocess.PIPE,
    stderr=subprocess.STDOUT,
    start_new_session=True,
    text=True,
)
```

Here `unset` lists `-u` flags for credential variables, and the argument that creates the group is `start_new_session=True`.